A freelance developer has a Slack bot answering questions from her laptop through a temporary public tunnel. Her client wants it running somewhere permanent, and she wonders how much of the code she has to rework.

She built it from the Slack × Claude Managed Agents webhook bridge, found at `managed-agents/slack` in the `anthropics/claude-quickstarts` GitHub repository. In local development, `ngrok http 3000` supplies the public URL where two webhooks arrive: Slack posts @mentions to `/slack/events`, and Anthropic posts session signals to `/managed-agents/webhook`.

The production notes in the bridge's `skill.md` keep this step short: "Replace ngrok with a real deploy. Nothing else changes." That statement covers the move off the tunnel. The same notes list multi-instance idempotency, multi-workspace distribution and threaded conversations as separate items, each with a change of its own.